**Q: Which event tells me that a workflow thread handed its result back? I've been marking threads finished when they go `idle`.**

There is no such event. In Claude Managed Agents dynamic workflows (beta), nothing records a thread's result to the workflow.

Marking on `idle` is too early, because a run's thread with status `idle` can still continue. Watch the primary stream for that thread's `session.thread_status_terminated` instead. It signals that the thread is done.

Read it narrowly: the event doesn't say whether the thread returned a result. A dashboard can label such a thread "done", but it has no basis in that event for labeling it "returned a result".